**When I point Claude at an uploaded PDF, can I label it, add some background, and get citations back?**

Yes, all three. The `document` content block in the Claude Messages API references a PDF or text file from the Files API through `source`, and it takes three optional fields at the same level as `source`:

```json
{
  "type": "document",
  "source": {
    "type": "file",
    "file_id": "file_011CNha8iCJcU1wXNR6q4V8w"
  },
  "title": "Document Title",
  "context": "Context about the document",
  "citations": { "enabled": true }
}
```

Your label goes in `title`, and background about the document goes in `context`. Setting `citations` to `{"enabled": true}` switches citations on. A block with only `type` and `source` is also valid, since you can omit any or all of the extra fields.